**What exactly goes in `change.patch`? Format, scope, paths? Claude eval built with `/claude-api build-eval`.**

The format is a unified diff. The scope is the harness files that were edited for that variant. The paths must be the real source paths in your project, so cut the diff against the files where they actually live and not against copies kept somewhere else.

Only non-baseline variants (`v1`, `v2` and later) need this file. The report reads it to draw the diff view in the Harness Changes panel. If the patch is absent, the report still builds with no error and that diff view is missing.